Most days, counsel Anders reviews agreements for things his software company buys. Today the deal runs the other way: his company is selling, and he needs a review written from the seller's position.

The Commercial Counsel plugin in Anthropic's claude-for-legal repository assumes the user is the **customer** in most reviews. When the user is the vendor, they should flag it, and the review flips the playbook polarity. The playbook is the team's set of contract positions.

Anders should therefore state that he is the vendor when he requests the review. The side matters because it flips nearly every playbook position, including liability caps, indemnity direction, termination rights and IP ownership. The plugin's configuration can hold a sales-side and a purchasing-side playbook in parallel, and review skills check which side applies before reading the playbook.